A colleague sent Owen an internal tool as a plain folder with no version history. He wants to look it over for security holes and is unsure whether his laptop has what the job needs.

The Claude Security plugin has three requirements:

- Claude Code with the plugin installed
- Python 3.9 or newer on `PATH`
- A git checkout for scanning changes and suggesting patches

The last one has an exception that suits Owen: a whole-repository scan works without a git checkout. He can scan the folder as it is, but scanning changes or getting suggested patches would need it to be a checkout. To install the plugin from the official Anthropic marketplace and load it in the same session, he runs:

```
/plugin install claude-security@claude-plugins-official
/reload-plugins
```